**The `skills` list in the Claude Agent SDK**

The `skills` option on `query()` in the Claude Agent SDK accepts a list of names, and Claude may then invoke only the skills on that list in the main conversation. A skill that you wrote goes in under its directory name, so `.claude/skills/pdf/SKILL.md` is listed as `pdf`. A skill that comes from a plugin is written in the form `plugin:skill`.

```python
from claude_agent_sdk import ClaudeAgentOptions

options = ClaudeAgentOptions(skills=["pdf", "docx"])
```